The trip-planning assistant of a ferry operator has two parts. One classifies passenger messages against a JSON schema, and the other gives Claude tools for checking sailings, each marked `strict: true`. A new engineer has learned how data is retained for the first part and wonders whether the tools need a separate answer.

One answer covers both on Claude Platform. Setting `strict: true` on a tool is called strict tool use, and it runs through the same grammar pipeline as structured outputs, the feature that makes responses follow a JSON schema. Both therefore share qualified eligibility for zero data retention (ZDR), on these terms:

- Restrictions apply to Covered Models.
- Prompts and Claude's outputs are not stored.
- The JSON schema alone is cached, for at most 24 hours since last use.

The engineer can record the same terms for the sailing tools and for the message classifier.